**Q: Got the Claude Tag code from Slack. What now, and who gets billed?**

Redeem it on the Claude Tag setup page at `claude.ai/admin-settings/claude-tag`, signed in as an Owner of your Team or Enterprise organization. Paste the code into the **Paste the pairing code** field. When it's accepted, **Connected to** followed by your workspace name appears under the field. Click **Pair workspace**, and setup continues to the next step that applies to your organization.

Once connected, Claude usage in that Slack workspace is billed to the Claude organization that redeemed the code. Do this promptly, since the code works once and expires 15 minutes after it's issued.